**`temperature` plus `top_p`: rejected even at the defaults**

`temperature` and `top_p` conflict in the Claude API. A request that holds both returns a 400 error on Claude Opus 4.6, Sonnet 4.6, Opus 4.5, Haiku 4.5, Claude Mythos Preview, and Claude 4.7 and later models. Default values don't avoid the error, since the presence of both fields is what triggers it. `top_k` is free of this conflict and can sit beside either field where it's accepted: API version `2023-06-01`, thinking off, and Claude Opus 4.6, Sonnet 4.6, Opus 4.5 or Haiku 4.5.